# Test plan for a project-deletion client (Compliance API)

These cases exercise a client that deletes projects for a Claude Enterprise organization. Mock the responses, because real deletes are permanent. The `is_coordinated` field separates classic projects (`false`) from projects in the new projects experience (`true`).

**Case 1: classic project with attached chats.** The mock returns 409:

```json
{
  "error": {
    "type": "invalid_request_error",
    "message": "The \"claude_proj_01KGp4eZNug9ri4kE35RSppq\" project cannot be deleted as it has chats attached to it. Delete or detach all chats, and try deleting the project again."
  }
}
```

Expected: the client retries only after each chat is removed with `DELETE /v1/compliance/apps/chats/{claude_chat_id}` or moved out of the project from claude.ai.

**Case 2: listing those chats.** Expected request: `GET /v1/compliance/apps/chats?user_ids[]={user_id}&project_ids[]={project_id}`. Fail the test if `project_ids[]` is sent alone, since it requires one or more `user_ids[]` values, which List organization users provides.

**Case 3: new-experience responses.**

| Mocked result of Delete project | Expected interpretation |
| --- | --- |
| 200 | Project gone |
| 403 | Refused by organization settings |
| 409 | Blocked by sessions |
| Timeout, 429, 5xx | Partial delete; apply retry handling |

The 409 here must not trigger the chat cleanup from case 1.

**Case 4: warnings before a new-experience delete.** The client tells the operator about two groups of chats. The first belongs to an upgraded classic project: those chats can continue in sessions in the cloud, most of the owner's sessions moved to the new project during the upgrade, and the delete can remove some. The second holds chats the owner opened from a Cowork session that the delete removes, which can stop taking messages and might not remain.